Between appointments, a veterinary receptionist needs one announcement about the clinic's holiday hours. She has a line or two of notes, no time to polish them, and wants to approve the result before it gets a slot on the calendar.

The `/post` command suits a single job like this. It is part of JuzPost - Social Media Scheduler, a plugin in the Claude marketplace, and it drafts and schedules one social media post with JuzPost from a short brief. Her notes about the hours serve as that brief. The order matters for her: the post is drafted from the brief, confirmation comes next, and scheduling follows the confirmation. Nothing in her brief has to be finished copy, since drafting is part of what `/post` does. The command handles one post, which is all she needs today.